Starting Claude Code cloud sessions from a terminal with `--cloud`, or scheduling recurring tasks with `/schedule`, becomes possible once the terminal GitHub connection finishes. A user who had no cloud environment may find a new **Default** one afterward, carrying **Limited** network access and no setup script. Its creation is only attempted, so the environment selector is the place to confirm it, change it, or add environment variables. The command that sends the `gh` token and then makes this attempt is `/web-setup`.